# Troubleshooting: parts of a Python tool result go missing

These entries apply to custom tools written with the Claude Agent SDK for Python.

**Symptom: the handler sets `structuredContent`, but the JSON never arrives.**
`structuredContent` is an optional JSON object, separate from the `content` array, that returns raw values as exact fields. The `@tool` decorator passes along just two keys of the handler's return dict, `content` and `is_error`, so this one goes nowhere. If the goal is for Claude to see the JSON, serialize it into a text block:

```python
return {"content": [{"type": "text", "text": json.dumps(data, indent=2)}]}
```

**Symptom: the application finds no structured data in `tool_use_result`.**
Reading structured data from that field requires a server that returns `structuredContent`. Either run a standalone MCP server separately and connect to it, or create an in-process `mcp.server.Server` object and pass it in an `McpSdkServerConfig`. The in-process route needs Python Agent SDK 0.2.140 or later, so check the installed version first.

**Symptom: after moving to one of those servers, Claude no longer gets the text blocks.**
This is expected. On a successful call with a non-empty `structuredContent` object, either kind of server causes Claude to receive the JSON instead of any text blocks in `content`.

**Symptom: a binary resource disappears and a warning is logged.**
A `resource` block embeds content under a `uri`, with an optional `mimeType` and exactly one of `text` or `blob`. The base64 `blob` field works only in TypeScript; the Python SDK drops binary resources from the result. Text content placed in `resource.text` works in both languages.